# Reference card: where async tools run on the Claude Messages API

**Purpose.** With async tools, an application acknowledges a slow custom tool call immediately and supplies the result later. They fit work measured in minutes: builds, test runs, jobs on another system. A tool that returns in seconds is simpler with an ordinary result, because late delivery usually adds a request and a response.

**Platforms.** The feature is stable on all of these:

- Claude API
- Amazon Bedrock
- Amazon Bedrock (bedrock-runtime), through InvokeModel only, not Converse, and not in AWS GovCloud
- Claude Platform on AWS
- Claude Models on Google Cloud (Anthropic managed)
- Claude Models on Google Cloud (Google managed)
- Microsoft Foundry

**Models.**

| Family | Model IDs |
| --- | --- |
| Fable | `claude-fable-5-2`, `claude-fable-5-1`, `claude-fable-5` |
| Mythos | `claude-mythos-5-2`, `claude-mythos-5-1`, `claude-mythos-5` |
| Opus | `claude-opus-5-6`, `claude-opus-5-5`, `claude-opus-5`, `claude-opus-4-8` |
| Sonnet | `claude-sonnet-5-6`, `claude-sonnet-5-5`, `claude-sonnet-5` |
| Haiku | `claude-haiku-5-5` |

Platforms offer different subsets of this table. The Claude API supports every model in it, while Claude Platform on AWS offers async tools on none of the Mythos models.

**Data retention.** Async tools are eligible for zero data retention (ZDR), with restrictions for Covered Models. Used without a message thread, they store nothing of their own. Message threads are a different case: they aren't ZDR eligible, and a thread's retention applies to the entire conversation, running calls included.